Since switching to Claude Opus 5, a subscription-box company's support agent resolves more tickets incorrectly. The project still has an old thinking setting, two refund rules that disagree, and an instruction to reason inside a home-made scratchpad.

This kind of stale text no longer fits the model, and it costs accuracy. It differs from over-obeyed instructions such as "verify twice," which cost money. In Anthropic's support-desk evaluation, three removals each restored accuracy on Claude Opus 5: a retired thinking setting, contradictory rules, and a hand-rolled scratchpad that conflicts with the model's own thinking.

The company's project contains all three patterns. Running `/claude-api prompt-audit` in Claude Code, a command from the Claude API skill, reads both prompts and request code, reports what was written for a different model, and proposes a diff.